Half of the support tickets at Canto are handled by the company's own agents on Claude, which also commit code, close out manual finance work, and carry out go-to-market (GTM) functions. Anthropic's "Voice of the CEO" customer story describes this arrangement as an agentic operating model and credits the move toward it to the executive who arrived at the digital asset management company in August 2022, CEO Wain Kellum.